**Agent creation and session creation in MCP setup**

Agent creation and session creation each handle one half of Model Context Protocol (MCP) setup in Claude Managed Agents (beta). At agent creation, you declare the servers by name and URL and supply no authentication tokens. At session creation, you supply authentication by referencing a vault, a collection of credentials registered beforehand. Because of the split, reusable agent definitions hold no secrets, and every session can authenticate with credentials of its own. On Amazon Bedrock, AgentCore Gateways replace the server URLs.